Heavy calls to the Zoom REST API are limited to 1/sec on a Free plan, 10/sec on Pro and 40/sec on Business+. For Medium calls the figures are 2/sec, 20/sec and 60/sec in the same plan order, and for Light calls they are 4/sec, 30/sec and 80/sec. These quotas belong to the account, so all apps share them rather than each getting its own. The numbers come from the Zoom plugin's `build-zoom-rest-api-app` skill, which lives under `partner-built/zoom-plugin` in the GitHub repository `anthropics/knowledge-work-plugins`.